**I'm new to making ad videos with Claude. With the quickdesign skill, how do captions end up on the finished clip, and what's doing the transcription?**

Captions are added after the video is generated. The quickdesign skill, in the anthropics/claude-plugins-community repository, tells Claude to put burned-in captions (text rendered into the video itself) on UGC, or user-generated-content, ad videos by running `quickdesign video subtitle` once generation has finished.

That command uses the fal-ai/workflow-utilities/auto-subtitle endpoint. The endpoint runs ElevenLabs ASR (automatic speech recognition) on the video's actual audio, which yields word-level timing, and then renders the styled captions with libass.

```bash
quickdesign video subtitle ./final.mp4 -o ./final-subbed.mp4 --wait
```